Token exchange into a workspace can be rejected even though a workload identity federation rule was enabled for that workspace without error. One cause is membership: the exchange succeeds only if the rule's target service account belongs to the workspace, and it belongs implicitly only to the default workspace. The enabling call raises no objection because the Claude API's Add Federation Rule Workspace endpoint (beta, `POST /v1/organizations/federation_rules/{federation_rule_id}/workspaces`) skips the membership check at enablement time.